An import into Claude Desktop on third-party (3P) loads an export zip file on a new device, and several setup steps follow it. The user accepts each project's instructions on the project's page. On that same page, after copying their folders to the device, they add each one again with **Add** next to **Folder**. They also turn on the plugins, skills and scheduled tasks that they want, set up their local MCP servers, and reconnect their connectors.